The head of HR at a call centre wants software that reads employees' moods from their faces and voices. The company's privacy counsel needs to know whether tools of this kind are forbidden in Europe.

In the ai-governance-legal plugin (anthropics/claude-for-legal), the `/ai-inventory` skill's summary of EU AI Act Article 5 lists three biometric or emotion practices as prohibited. One is emotion recognition in the workplace or education, with medical and safety exceptions, which is the entry counsel would compare against the mood tool. The others are real-time remote biometric identification in publicly accessible spaces for law enforcement, with narrow exceptions, and biometric categorization that infers race, political opinions, union membership, religious or philosophical beliefs, sex life or sexual orientation.

The skill presents these as summaries, not definitive text, and tags them for verification against the current Act, which the lawyer carries out.